MCP, the Model Context Protocol, is how Claude Managed Agents connects to servers that expose standardized third-party capabilities, with Asana, GitHub and Linear as examples. Setting up a server takes two objects. The agent, at creation, lists the servers to connect to in `mcp_servers`, an array with no auth field. A vault, the store for credentials that Anthropic manages on your behalf, holds the OAuth credentials. Secrets stay out of reusable agent definitions as a result.